The linter for a smart-thermostat firmware project runs on the team's build machine. The agent asked for it, the call was allowed, the script ran it, and a clean report now sits in a shell variable with nowhere to go.

Claude Managed Agents receives such output as a `user.custom_tool_result` event. A custom tool is executed by the client, so this request is sent after the call is allowed and the client has run the tool. With curl and no SDK:

```bash
HEADERS=(
  -H "Content-Type: application/json"
  -H "x-api-key: $ANTHROPIC_API_KEY"
  -H "anthropic-version: 2026-10-21"
  -H "anthropic-beta: managed-agents-2026-04-01"
)

curl -X POST https://api.anthropic.com/v1/sessions/$SESSION_ID/events \
  "${HEADERS[@]}" \
  -d '{"events": [{"type": "user.custom_tool_result",
    "custom_tool_use_id": "sevt_abc123",
    "content": [{"type": "text", "text": "No linting errors found."}]}]}'
```

The identifier goes in `custom_tool_use_id`, and the report travels as a text block inside the `content` array. The last header opts in to the Managed Agents beta.